Picture a team that defined an agent in Claude Managed Agents with the system prompt "You are a helpful coding assistant." and later adds a rule about always writing tests. After that update the original definition has not been edited. A new version now exists with the revised prompt. This follows from how the platform treats the agent object, which is immutable per version. The condition for a new version is that the update changes the agent.